Each short film submitted to a subtitling service gets its own agent run. To remember which subtitle files came from which run, the developer makes the agent prefix every filename with a job number and keeps a matching table by hand.

Claude Platform can answer that question from the session ID alone. `GET https://api.anthropic.com/v1/files` accepts a `scope_id` query parameter, which takes the ID of a Claude Managed Agents session and lists the files associated with that session. This is how the files that the agent wrote to `/mnt/session/outputs/` are found. The request includes the beta header `anthropic-beta: managed-agents-2026-04-01`.

```bash
curl "https://api.anthropic.com/v1/files?scope_id=$SESSION_ID" \
  -H "x-api-key: $ANTHROPIC_API_KEY" \
  -H "anthropic-version: 2026-10-21" \
  -H "anthropic-beta: managed-agents-2026-04-01"
```

With this cURL call, the service needs only the session ID, such as `sesn_abc123`, for each film.